Routine work does not need top-end settings on Claude Fable 5. The model performs well when turned down, often surpassing what earlier models delivered at `xhigh`, so `medium` or `low` is the suitable choice for such jobs. At the opposite extreme, workloads that are most sensitive to capability call for `xhigh`. These values are levels of effort, the setting that balances intelligence against latency and cost.